**The MCP Registry code is on GitHub, so I was going to deploy a copy on our own servers and ask the maintainers if I get stuck. That's a supported setup, isn't it?**

It isn't. The official MCP Registry codebase is not designed for self-hosting, and the registry maintainers cannot provide support for that use case. You can choose to fork it, but then maintaining and operating the fork is up to you, independently of the maintainers.

If the goal is a private registry of MCP (Model Context Protocol) servers, note that the MCP Registry, currently in preview, also defines an OpenAPI spec. A private registry can implement that spec to benefit from existing support in MCP host applications.